**How does the Zoom plugin's Windows Video SDK skill say I should structure video subscriptions?**

The `video-sdk/windows` skill in the Zoom plugin (in the anthropics/knowledge-work-plugins repository) teaches an event-driven pattern for the Zoom Video SDK for Windows. You write a C++ class that derives from the SDK's delegate interface, the type that receives session callbacks:

```cpp
class MainFrame : public IZoomVideoSDKDelegate {
```

That class overrides five callbacks: `onSessionJoin`, `onUserJoin`, `onUserVideoStatusChanged`, `onUserLeave` and `onSessionLeave`. The first three subscribe to users' video canvases, and the last two unsubscribe. The skill marks it as critical that subscription be event-driven and manual, so your code makes each subscribe or unsubscribe call itself when the matching event arrives.